**Overwritten results and failed downloads in a survey tool**

A market-research product fetches everything in a session's file list from its self-hosted Claude Managed Agents server and saves each item by name. Two bugs appear: the raw survey file that the product uploaded won't download, and one `summary.csv` replaces another in the target folder.

Both follow from how the self-hosted Files API (in preview) lists files. A session's list contains your uploads as well as the agent's outputs, and uploads can't be downloaded. Names aren't unique either, so each output should be stored under its file ID. In the Python SDK:

```python
betas = ["managed-agents-2026-04-01", "self-hosted-files-2026-12-09"]
for file in client.beta.files.list(scope_id=session_id, betas=betas):
    if file.downloadable:
        with client.beta.files.with_streaming_response.download(
            file.id, betas=betas
        ) as content:
            content.stream_to_file(file.id)
        print(f"Saved {file.filename} as {file.id}")
```

The `downloadable` check passes over uploads, and the printed line links each ID to its original name.